**Claude Cowork: two safeguards**

The Claude Cowork product guide from Anthropic names two safeguards that apply while Claude works on a task. The first is that Claude requires the user's permission to delete files. The second is that Claude has strong guidance to require explicit confirmation in five situations: solving captchas, making purchases or engaging in financial transactions, handling sensitive data, deleting files, and modifying system files.